**Working with EFS from a local terminal**

*First week on this project. I want to try onboarding a customer by hand from my own computer, then send Claude a test message. What do I log in with?*

Use CLI sign-in. It's the credential for making Enterprise Frontier Safeguards (EFS) onboarding calls (the user profile and eligibility list calls) on your own machine.

For the test message, the workspace has to be the right one. Sign in under a CLI profile for the workspace you want, activate that profile, and confirm the result:

```bash
ant profile activate <profile>
ant auth status
```

Don't skip the second command. A Messages API request goes through the workspace that its credential acts on, and a request through the wrong workspace can succeed without EFS.